**Q: I heard that if I build custom video layouts into my Zoom app, it ends up labeled an "Immersive App" on the Marketplace. Is that right, and is there a minimum client version?**

Yes. An app that uses the Layers API of the Zoom Apps SDK is categorized as an "Immersive App" on the Marketplace. The Layers API, at v1.5, is the part of the SDK for building immersive video layouts and camera overlays, and it requires Zoom Client v5.10.6 or later. These details come from the Layers API reference in the `zoom-apps-sdk` skill of the partner-built Zoom plugin for Claude, published in the GitHub repository anthropics/knowledge-work-plugins. Some individual features carry their own version markers above that baseline, such as `cameraModeMirroring` at v5.13.5+.